**Answering account questions while skipping chatter**

Suppose a team wants Claude to respond whenever an account name or an open item comes up, tagged or not, and to keep quiet about scheduling and social talk. One message in the channel sets this up:

```
@Claude remember for this channel: when someone posts an account name or asks about an open item, reply even if nobody tagged you. Stay out of scheduling and social chatter.
```

The line goes into the channel's notes, and Claude takes it into account each time it considers answering. This is how Claude Tag is told which messages merit a reply without a direct tag.